**Worked example: pruning a claims ledger client-side on the Claude API (Python)**

An insurance agent in the Claude Cookbook's cost optimization notebook (published August 9, 2026) works through three claims in one Claude API conversation. Early on, a precedents lookup returns a ledger of about 135K tokens. The notebook shrinks it with two Python functions:

```python
def prune_tool_results(messages, summarize):
    pruned = copy.deepcopy(messages)
    for m in pruned:
        if m["role"] == "user" and isinstance(m["content"], list):
            for block in m["content"]:
                if block.get("type") == "tool_result":
                    block["content"] = summarize(block["content"])
    return pruned

def keep_extract(content):
    if len(content) < 2000:
        return content
    rows = content.count("\n")
    return f"[claims ledger: {rows:,} rows reviewed; full listing dropped after use]"
```

Results shorter than 2,000 characters pass through untouched. Longer ones become a single line that records the row count.

Timing follows the jagged pattern: bulky results accumulate, then go in one pass, so the message array is byte-identical between prunes. Here the prune ran only at claim boundaries, with `cache_control={"type": "ephemeral"}` set. Context fell from 149,429 tokens on the last turn of the first claim to 14,446 on the next turn, and 13,237 prefix tokens were still read from cache. The run cost $1.2820, 29% less than the unmanaged loop.

One warning applies. On a model that runs a preserved thinking check, collapsing an earlier tool result counts as editing history and invalidates every later thinking block, so the next request can be rejected. Use server-side edits on such models, or drop the affected thinking blocks while pruning.

Those server-side options, context editing and compaction, treat the work as one continuous thread whose earlier steps may still matter. A self-contained lookup, where only the result is needed, can be handed to a subagent instead.